New to the IT team, Hana has been asked to learn how Claude Tag network rules look so that she can explain them to coworkers. A realistic sample would help her more than a list of field names.

The example response of the Claude API's beta Get Bundle Domain endpoint gives her one. It shows a Bundle Domain, a rule that allows or blocks requests in the sessions that can use its Bundle. This sample is an allow rule, with `action` set to `{"type": "allow"}`. Inside `match`, `hosts` is `["example.com"]`, `methods` is `["GET", "HEAD", "OPTIONS"]`, `path_patterns` is `["^/docs(/|$)"]`, `ports` is `[443]` and `condition` is `null`. At the top level, `read_only` is `false`.

Hana can compare it with a real rule by calling `GET /v1/organizations/claude_tag/bundles/{bundle_id}/domains/{domain_id}` with her organization's identifiers.